**Q: My tools all read from one very wide table, and right now each of them sends Claude the entire row. Is there a tidier pattern?**

Yes: give each tool its own slice of the row so payloads stay scoped. The example claims agent in the Claude Cookbook's Cost Optimization guide for the Claude API defines a tuple of column names per tool and serializes only those columns. In Python:

```python
import json

_FRAUD_COLS = ("siu_score", "indicators", "fraud_note")

def _slice(cid, cols):
    return json.dumps({k: CLAIMS.get(cid, {}).get(k, "") for k in cols})
```

`CLAIMS` is a dict of claim rows keyed by claim ID. The `check_fraud_signals` tool returns `_slice(cid, _FRAUD_COLS)`, which holds just three fields. The `get_claim` and `get_policy` tools call the same function with their own tuples of eight columns each. A missing column comes back as an empty string.